"Outcome" is the Claude Managed Agents term (the product is in beta) for a target handed to a session. It carries two pieces of information: what the end result should look like, and how the quality of that result is measured. Once a session has one, the agent works toward it, evaluating its own work and iterating until the outcome is met. A request to build a DCF model for Costco as an .xlsx file, paired with criteria for judging that model, is one such target.